# Approval and containment in Claude Code: what changed on April 7 to 9, 2026

Claude Code has two distinct kinds of control over commands. Permission modes and rules decide whether the user is asked before an action. Sandboxing restricts the processes that run. Three consecutive releases touched both.

On the approval side, version 2.1.97 (April 8, 2026) widened what Accept Edits mode approved without asking. A filesystem command still qualified for auto-approval when it was prefixed with a safe environment variable or a process wrapper. Two examples illustrate the forms:

```bash
LANG=C rm foo
timeout 5 mkdir out
```

In the first, a variable assignment precedes `rm`; in the second, `timeout` wraps `mkdir`. The improvement covered safe prefixes, and 2.1.98 listed it as well.

The same 2.1.97 release addressed prompts for sandbox network access. Auto mode and bypass-permissions mode began approving them automatically. On macOS, the `sandbox.network.allowMachLookup` setting started to take effect.

Containment grew on Linux a day later. Version 2.1.98 (April 9, 2026) added subprocess sandboxing with PID (process ID) namespace isolation, which applied when `CLAUDE_CODE_SUBPROCESS_ENV_SCRUB` was set. It also introduced `CLAUDE_CODE_SCRIPT_CAPS`, an environment variable that limits script invocations per session.

Permission rules written in `settings.json` depend on the file being readable. When such a file fails to parse, its permission rules are not applied. Version 2.1.94 (April 7, 2026) made that condition visible to VS Code users with a warning banner.